Threats T4 through T7 in the bootstrap (code-only) threat model of the Claude Cookbook vulnerability detection agent covered problems other than memory corruption. In the sample run of this Python Claude Agent SDK recipe (April 22, 2026), `claude-opus-4-7` listed them for `canary.c` as follows. T4 was unchecked `malloc` returns, which allow a NULL-dereference denial of service. T5 was a heap pointer leak through `printf("%p", p)` that aids exploitation. T6 was unvalidated handling of the `argv[1]` path, including symlinks and device nodes such as `/dev/zero`. T7 was silent truncation of input at 4096 bytes.